The practice-mix question in the cold-start-interview skill of the ip-legal plugin (Anthropic's claude-for-legal repository) reads "Which IP subject matters do you work in? (Select all that apply)". It offers six choices, each with kinds of work attached:

- Patents: prosecution, litigation, licensing
- Trademarks: clearance, prosecution, enforcement, brand protection
- Copyright: clearance, licensing, DMCA, enforcement
- Trade secrets: protection programs, misappropriation, employee exit
- Open source: compliance, licensing, policy
- Design: design patents, trade dress